With the Claude API's `memory_20250818` tool enabled, an agent's default first move in a new session is to view `/memories`, the directory where its persistent notes are stored. The cause is a system prompt that the tool auto-injects, telling the agent to check memory before anything else. This opening view is how the agent discovers notes saved by earlier sessions. In the Claude Cookbook context engineering tutorial (March 20, 2026), all three memory sessions began with `view /memories` on turn 1.